**Questions and answers: telemetry and default fetching in Claude Code**

*Does telemetry contain my source code?*
No. Claude Code's telemetry events exclude user data like code, file paths and Bash commands.

*How do I opt out?*
Give `DISABLE_TELEMETRY` a value. The usual choice is `1`, though anything non-empty counts. Feature-flag fetching is disabled at the same time.

*My shell profile already has `DO_NOT_TRACK=1` for other tools. Do I need a second variable?*
You don't. Many developer CLIs recognize `DO_NOT_TRACK`, and Claude Code follows that convention. The result matches `DISABLE_TELEMETRY`, and that includes the effect on feature-flag fetching.

*Do the two variables treat `0` alike?*
They differ, and this is the common trap.

| Value | `DISABLE_TELEMETRY` | `DO_NOT_TRACK` |
|---|---|---|
| `1` | opts out | opts out |
| `0` | still opts out | leaves telemetry on |

`DO_NOT_TRACK` is read as an ordinary boolean. `DISABLE_TELEMETRY` departs from most on/off variables: `0` and `false` both keep you opted out, and telemetry returns only when the variable is unset.

*Which variable stops Claude Code from fetching claude.ai MCP servers?*
That is a separate control named `ENABLE_CLAUDEAI_MCP_SERVERS`. Fetching is on by default for logged-in users, and the value `false` ends it. If you configure Claude Code through a settings file, use the `disableClaudeAiConnectors` setting for this instead.

```bash
export DO_NOT_TRACK=1
export ENABLE_CLAUDEAI_MCP_SERVERS=false
claude
```

This example opts out of telemetry, disables feature-flag fetching, and skips the claude.ai MCP servers for the current terminal session.